After editing a configuration file to link Claude Code with an external service, a freelance web developer finds that the connection is not working, and he cannot tell what he got wrong. The claude-automation-recommender skill in the Claude Code Setup plugin (anthropics/claude-plugins-official) addresses this in its reference on MCP servers, the Model Context Protocol connections that give Claude access to external tools and services. Its debugging advice is a single command:

```
claude --mcp-debug
```

According to that reference, running `claude --mcp-debug` helps identify MCP server configuration issues in Claude Code. The same reference names the places where such configuration lives: a project's `.mcp.json`, available only in that directory, and the global `~/.claude.json`, available across all projects.